**Session-usable identities in a self-hosted Agent Proxy setup**

In a self-hosted Agent Proxy deployment (public beta) for Claude Code, sessions can use several identities: the runners' identity, the proxy's cloud identity, and credentials held in Claude Tag bundles or the secrets file. Each must have limited rights. None may give a session a route to the machines, disks, snapshots, VM images, or secrets belonging to the proxy, to other runners, or to the orchestrator that handles on-demand runners.